A developer building a bug-triage agent needs a Linear API token, and the colleague who can issue one is away until Monday. She assumes the whole project is blocked and is about to set it aside.

With Claude Managed Agents, most of the work can proceed. Credentials bind at session setup, in the `sessions.create()` call. A session is one run of the agent, so the token matters only when the agent is about to run.

Before then she can design the agent config, with its tools, skills, model and system prompt, and plan for the Linear MCP server while noting that it will need a Linear API token at kickoff. She can also design the environment config, which defines the sandbox. On Monday she collects the token and sets up the session, where the credential binds.